**How the document index is counted in Claude citations**

The document index in a Claude API citation, returned as `document_index`, identifies which document supports a claim. Counting begins at 0 and runs over the list of all document content blocks in the request. It spans every message and does not restart with each new one. In a conversation whose first user message holds a contract and an invoice, and whose later user message adds a receipt, the contract is 0, the invoice is 1 and the receipt is 2.